**I assumed I had to turn on `OTEL_LOG_TOOL_DETAILS` to see anything useful about iOS Simulator actions. Is that right?**

No. On Claude Code's `claude_code.host.mobile_simulator.action` OpenTelemetry event (Claude Code v2.1.213 or later), which records actions handled by Claude Desktop's built-in iOS Simulator tools, the attributes that Claude Desktop supplies are sent with or without that variable. Their keys begin with `sdk_host.`, and every one of their values is a string, so you compare against `"true"` and not a Boolean.

What the variable changes is a different event. With this setting, the tool result event includes the tool's arguments, such as the text that was typed and URLs without redaction:

```bash
export OTEL_LOG_TOOL_DETAILS=1
```